**What does `memory_store_org_limit_exceeded` mean on a Claude Managed Agents dream? I didn't create any memory store myself.**

The dream's pipeline provisions working storage as it runs, and this `error.type` means your organization hit its memory-store cap while that was happening. A dream is the research preview job that builds a new memory store from an existing one and past sessions. Two other error types also describe the run rather than your inputs:

| `error.type` | Cause |
| --- | --- |
| `memory_store_org_limit_exceeded` | The organization reached its memory-store cap while the pipeline was provisioning working storage. |
| `timeout` | The pipeline exceeded its runtime budget. |
| `internal_error` | The pipeline failed in an unclassified way. |

The known error types are not an exhaustive list, so give your handler a default branch for other values.